Sprint planning at a bike-share operator produces one ticket: "get every Claude key out of the environment where the fleet-rebalancing agent runs code." The lead wonders whether one ticket covers it.

It needs two. The agent uses a `limited` cloud sandbox in Claude Managed Agents (beta), and clearing Claude keys from one takes two jobs.

1. **The migration steps.** Find the keys, check who owns each, move out calls that use another organization's key or that fail with any organization's key, and remove the API keys that other organizations own. The Claude API accepts many of the failing calls before December 14, 2026, so finish by then.
2. **A separate follow-up.** This covers what the first job leaves: keys from the session's organization, which runs the session, and from trusted organizations, whose credentials you've allowed in your sandboxes. Move their remaining calls out and remove those keys, vaulted ones included.